Claude Managed Agents for Amazon Bedrock and Claude via AWS AI Factories are two offerings that Anthropic presented in an article dated Dec 2, 2026, titled "New ways to build with Claude on AWS". Anthropic says the two give customers more choice in how they build agents and where they deploy Claude.